A Rust developer about to call `client.beta().vaults()` for Claude Managed Agents (beta) needs to know where the vault types are. The resource name in the method path is the clue: it doubles as the module name, which leads to `anthropic::types::beta::vaults`. The same reasoning sends a toolset type to the `agents` module and a cloud config type to `environments`. Exact spellings should come from the `anthropic` crate's source or its `api.md`, never from guesswork.

```rust
use anthropic::types::beta::agents::BetaManagedAgentsAgentToolset20260401Params;
use anthropic::types::beta::environments::BetaCloudConfigParams;
```